Nothing has moved for an hour in a container port's yard-planning session. The agent's work runs on the port's own hardware, the session looks as if it is waiting for input, and the event list contains no error.

On a self-hosted environment in Claude Managed Agents, this pattern (`idle`, `stop_reason: requires_action`, no error event) can mean that the worker failed the work item it had claimed. A memory-store mount error is one example. Sending `user.interrupt` re-queues the work so that the next worker claim picks it up, as in this TypeScript call:

```ts
await client.beta.sessions.events.send(sessionId, {
  events: [{ type: 'user.interrupt' }],
});
```

The same stop reason also appears when a call is waiting on the client for a tool result or confirmation, so pending calls deserve a look too. On other idle sessions, an interrupt is normally a no-op.